**"What you need to know" and "how to do things"**

"Here's how to do things" is the message Anthropic attaches to a capability that travels with Claude into any conversation or project, and that capability is a Skill. "Here's what you need to know" is the message of a knowledge base that you work inside, which is a Project. Anthropic labels this contrast the key difference between Projects and Skills in the guide "Skills explained," dated March 5, 2026.